Drafting brief sections, building chronologies, charting claim elements, running a setup interview, adjusting a practice profile, drafting demand letters and watching court dockets each have a named item in one Claude marketplace plugin. In that order the items are brief-section-drafter, chronology, claim-chart, cold-start-interview, customize, demand-draft and the scheduled agent docket-watcher, all listed as included in Litigation Legal.